A recipe assistant starts returning 400 errors after its developer adds a friendly lead-in ahead of the pantry lookup's output:

```json
{"role": "user", "content": [
  {"type": "text", "text": "Here are the results:"},
  {"type": "tool_result", "tool_use_id": "toolu_01"}
]}
```

Order is the cause. In a Claude API user message that carries tool results, the `tool_result` blocks (the answers to Claude's tool calls) must lead the content array, and any text goes after all of them. Text placed ahead of a result triggers the 400 error. This arrangement works:

```json
{"role": "user", "content": [
  {"type": "tool_result", "tool_use_id": "toolu_01"},
  {"type": "text", "text": "What should I do next?"}
]}
```

Trailing text like this is valid when the assistant turn called only client tools, meaning tools that the application runs itself, such as the pantry lookup.